**client-review skill notes on approaching the client**

The `client-review` skill, in the meeting-prep-agent plugin of Anthropic's anthropics/financial-services repository, ends with a list of Important Notes, three of which concern how to approach the client. The first is to know the client before the meeting by reviewing notes from the last one. The second reads "Lead with what the client cares about, not what you want to talk about". The third says that bad performance should be addressed directly, with no hiding or spin.